Lena, a backend developer, updates Claude Desktop, starts a Code session on "This computer", and finds that her test script no longer sees the database address she had set once for the whole machine in the app.

Claude Desktop v2.31226.0 (2026-10-08) changed where Code keeps environment variables, the named values that programs read when they run. They moved onto saved environments. "This computer" started clean, which explains the missing value. Existing machine-wide variables were not discarded: they were copied into the environments created for the user.

Lena should start her session from one of the environments created for her, where the old variable was copied, instead of from "This computer". To confirm which one she is on, she can look at the session's Environment card, which from that release showed the saved environment the session started from.